A transcript viewer that Marcus wrote shows an agent calling a built-in tool, but in some threads the tool's output never appears. His code filters the event list for `agent.tool_result` and drops everything else, so those calls look as if they went unanswered.

The cause lies in how Claude Managed Agents on Amazon Bedrock reports tool output. When he calls the beta List Session Thread Events endpoint, `GET /anthropic/v1/sessions/{session_id}/threads/{thread_id}/events`, the result of a built-in tool call can come back as a `user.tool_result` event or as an `agent.tool_result` event. A client that checks for only one of these types can miss results.

Marcus widens his filter so that either value of an event's `type` field counts as a tool result:

```python
if event["type"] in ("user.tool_result", "agent.tool_result"):
    show_tool_result(event)
```

Here `show_tool_result` is his own rendering function, and `event` is one item from the response's `data` array.